**Should I write retry logic for when the diagnostics comparison can't finish? I'm using the Python SDK.**

Not for that. Claude API cache diagnostics is best-effort and never blocks or fails your request. When diagnostic information isn't available, the response reports a `cache_miss_reason` of type `unavailable`. When the comparison was still running, you get `cache_miss_reason: null`, which is inconclusive, so check the next turn.

What your code does need is a guard for empty values before it reads `type`:

```python
if (
    response.diagnostics is not None
    and response.diagnostics.cache_miss_reason is not None
):
    print(response.diagnostics.cache_miss_reason.type)
```

Here `response` is the result of `client.beta.messages.create` called with the `diagnostics` object.